A QA engineer has two jobs for an inbox assistant: print the names of all active automations, and get hold of one automation's function so that she can test it with a sample email. So far she has been opening the script files by hand.

The assistant uses `ListenersManager`, the TypeScript class from the email-agent demo in Anthropic's claude-agent-sdk-demos repository that loads listeners (event-driven email scripts). It has a lookup method for each job:

```typescript
const names = manager.getAllListeners().map(c => c.name);

const listener = manager.getListener("package_tracking");
if (listener) {
  console.log(listener.config.event);
}
```

`getAllListeners()` returns the `ListenerConfig` of every loaded listener, without the handlers. `getListener(id)` returns the `ListenerModule` for that ID, which holds both `config` and `handler`. It returns `undefined` if no listener with that ID is loaded, which includes listeners whose `enabled` value is false, so she checks the result before using it.